**Q: I'm new to this. How do I save just one project from standalone Claude Design to my computer, and will it eat into my usage?**

It's free and doesn't count toward your usage limits. The steps:

1. Open the project in standalone Claude Design.
2. Click "Share," or "Export" if the project has already moved to Claude.
3. Choose "Project HTML." For a slide deck, it's under "More formats."
4. Keep "Project archive" selected and click "Export."

You get a .zip file with every file in the project, but not its chats or comments. This one-at-a-time method is the one to use with the HIPAA-ready configuration. Download before the standalone version closes on December 14, 2026.